Priya leads platform engineering at a logistics company. Her team, the security team and the observability team all edit one JSON file that controls Claude Code on every developer laptop, and their edits keep colliding.

Claude Code managed settings, the policy an organization deploys to developers' machines, can be divided across files. When several teams own parts of one file-based policy, each team puts its part in its own file inside a `managed-settings.d/` directory instead of editing one shared file. That directory sits next to `managed-settings.json` in the same system directory: `/Library/Application Support/ClaudeCode/` on macOS, `/etc/claude-code/` on Linux and WSL, and `C:\Program Files\ClaudeCode\` on Windows.

On Priya's Linux fleet, the layout becomes:

```text
/etc/claude-code/managed-settings.json
/etc/claude-code/managed-settings.d/10-telemetry.json
/etc/claude-code/managed-settings.d/20-security.json
```

Each team now maintains only its own file.